# Troubleshooting: added hosts during an MCP tunnel certificate option change

These entries cover Claude Enterprise MCP tunnels where a second install with a new certificate option is replacing the first. An added host is an extra Docker Compose host that was added from an install, which acts as its first host.

**The added hosts are still on the old certificate authority (CA).** This is expected. Setting up the second install doesn't change them, and they keep using the first install's CA. To move a host, remove it with that host's own name and directory, then add it again from the second install, which is now the first host.

**It is unclear when the hosts can move.** Wait until the second install passes the setup page's tool call test. Unless the first install had to be removed early, neither the host moves nor the removal of the first install happens before that result. Move the hosts, then remove the first install.

**A tunnel client was refused.** Count the pods and hosts across every install. A total above three can cause one to be refused. With two added hosts, one should be removed before the second install is added.

**A host taken down earlier is still missing.** Hosts may have been removed to stay within three clients, or because the first install was removed early. Add them back once the second install has passed its test, with the second install as their first host.

**An Owner asks whether to revoke the old CA.** Revocation belongs to the removal of the first install and happens only if nothing else uses that CA.